**`CLAUDE_CODE_MAX_WEB_SEARCHES_PER_SESSION`**

`CLAUDE_CODE_MAX_WEB_SEARCHES_PER_SESSION` tunes the limit on WebSearch tool calls that Claude Code introduced in version 2.1.212 (July 17, 2026). The limit applied across the whole session, had a default of 200 calls, and was added to stop runaway search loops. Spelling out the default explicitly looks like this:

```bash
CLAUDE_CODE_MAX_WEB_SEARCHES_PER_SESSION=200
```